**Q: Is there a command that walks me through upgrading my code to a newer Claude model?**

Use the `migrate` subcommand of the `claude-api` skill, the open-source Agent Skill bundled with Claude Code. Type this in any environment where the skill is installed:

```text
/claude-api migrate
```

Claude then works from step-by-step guidance for moving a Messages API application to a newer Claude model. That guidance addresses two kinds of difference. Breaking changes are one. Behavior shifts between models are the other, so the migration help looks at how the newer model acts as well as at what stops working.